Cutting the history of a Claude API conversation and keeping the later turns leaves their thinking blocks invalid on models with preserved thinking, Claude Fable 5.1 included. Two other patterns end the same way: holding on to turns by pausing after compaction (a beta feature) has triggered at a token threshold, and retaining replies Claude wrote while client code prepared a summary in the background. All three run into the prefix check, the comparison between a thinking block sent back and the conversation it was produced in.